At a game studio, producer Lena sees Claude turn up in several public Slack channels whose names resemble one another. Nobody invited it, and nobody recalls pressing any button in a direct message. She has been tallying the appearances in a spreadsheet to find the cause.

The likely source is an auto-join channel pattern in Claude Tag, Claude's Slack integration. An admin sets such a pattern, and Claude joins a public channel whose name matches it. Slack's audit log records that join as the Claude app, with no inviter.

To check, an admin opens Claude Tag settings at `claude.ai/admin-settings/claude-tag` and reviews the auto-join patterns on the **Advanced** tab. There are two places to look: the workspace's page and the **Slack** page. Nothing is misconfigured when a match brings Claude in. For a channel where it doesn't belong, `/remove @Claude` removes it.